Every streamed chunk looks alike to Dare, who is wiring a research agent into a team dashboard. All of them arrive labelled `event: message`, so his code guesses which one is the answer by checking text length.

No guessing is needed with the server from the Claude Cookbook notebook "Hosting your agent" (May 22, 2026). The JSON on each `data:` line includes a `type` field that names the kind of Claude Agent SDK message. What the agent says comes with `"type": "AssistantMessage"`. The wrap-up of the whole run, with duration, cost and usage, comes with `"type": "ResultMessage"`, and it is the message immediately before `event: done`, the event that closes the stream.

Dare can branch on `type`: display the text of `AssistantMessage` events in the chat pane, and treat `ResultMessage` as the run's closing summary for his status panel.